Samira is head of operations at a company that has begun selling in more places and in more than one currency. She wants to ask Claude where the company stands across those places and which conversion rates apply, using what is already in Anrok, the company's tax data system.

Three tools in the Anrok plugin from the Claude marketplace bear on her questions: `get_nexus_status`, `list_jurisdictions` and `get_currency_conversion_rates`. They sit alongside the plugin's tools for transactions, certificates, filings, customers and products.

`get_nexus_status` gets nexus status, which the plugin's listing names as one of the things Claude can read once Anrok is connected. `list_jurisdictions` lists jurisdictions, and `get_currency_conversion_rates` gets currency conversion rates, which is the tool for the currency half of her question. To use them, Samira adds the plugin through the "Add to Claude" button at claude.com/marketplace/plugins/anrok.